**Full Run or Eval: Two Feedback Loops in Agent Battle**

In Anthropic's Agent Battle workshop, a participant sets an agent's model, system prompt, skills and MCP tools, and Anthropic's cloud runs the agent against a local Minecraft bot over MCP. The main editing surface is the `system` prompt in the `AGENT = dict(...)` block of `my_agent.py`. After a change, there are two ways to test it.

| | Full run | Eval |
|---|---|---|
| Command | `python3 my_agent.py` | `python3 my_agent.py --eval` |
| Duration | 5 minutes | About 30–60 seconds |
| What happens | The agent plays Minecraft | The configuration is scored on single-turn decision probes |
| Output | A result posted to the leaderboard | A report of which probes it gets wrong |

The eval involves no Minecraft run and no vein luck, so it gives faster feedback on the configuration's decisions. The full run is what the competition ranks: most diamonds wins, and fewest tokens settles a tie. Attempts are unlimited, yet they never add together, and only the best one stands. The 5-minute cap and start position are set by the bot and enforced by the leaderboard, not by `my_agent.py`. When setup created `.venv/`, a new terminal needs `source .venv/bin/activate` first.

A full run can also be watched. The page at `http://localhost:8088/view` shows the bot's first-person camera with a live diamond counter and inventory, and `localhost:3007` is the fallback. Underground, the picture may be blank blue because prismarine-viewer issue #250 keeps it from rendering y<0. A postinstall patch from `npm install` addresses this. With an old `node_modules`, run the command below and then hard-refresh; the HUD overlay works either way.

```bash
(cd bot && node patch-viewer.cjs) && ./setup.sh --restart
```